A beta header is how a Claude API request gains access to experimental features and new model capabilities ahead of their arrival in the standard API. One example is `compact-2026-01-12`. Sent on a Messages API request, it gives access to threshold compaction, a beta feature in which the API summarizes older context once the conversation reaches a token threshold that the developer sets.